# Incident review: a minute of rejected token exchanges

This illustrative review follows a team that runs its own SPIRE OIDC discovery provider and reaches the Claude API through Workload Identity Federation (WIF). With WIF, a workload posts a JWT from its identity provider to `POST /v1/oauth/token` and receives a short-lived Anthropic access token.

**What the workload logged.** For a little under a minute, exchanges came back as `401` `authentication_error` with the message `Authentication failed`. The response said nothing more, and that is deliberate: the message is fixed whichever check denies the JWT, and the deny reason goes to the authentication history in the Claude Console.

**Where the engineer looked.** She opened the history page at https://platform.claude.com/keys/workload-identity?tab=history before touching any token. Recent attempts there list the issuer and rule that Anthropic evaluated, the JWT claims it inspected, and the validation step that failed, which usually removes the need to inspect a JWT by hand.

**Cause.** The provider had published a new signing key and begun signing with it at once. The issuer was registered in `discovery` mode, and in that mode, as in `explicit_url` mode, Anthropic caches the JWKS (the issuer's set of public keys). Tokens signed with a newly published key might fail with a signature error for up to 1 minute while that cache refreshes.

**Corrective actions.**

1. Add each new key to the JWKS at least 15 minutes before signing with it.
2. Leave the replaced key in the JWKS until every token it signed has expired.
3. Ask the owners of other self-operated issuers to confirm that their rotation policies publish keys ahead of first use. A self-managed Kubernetes cluster and an Okta custom authorization server with a configured rotation schedule both belong on that list. Managed identity providers typically handle this ordering themselves.